Once a Claude Managed Agents tool call has paused with its permission evaluated to `ask`, the Go program replies by sending its decision to the session as an event. The reply identifies the call by copying the paused stream event's `ID` into `ToolUseID`. With the Go SDK's beta API, the same `Events.Send` method that carries user messages also carries this reply, using the `OfUserToolConfirmation` variant.

```go
current := stream.Current()
if current.EvaluatedPermission == anthropic.BetaManagedAgentsAgentEvaluatedPermissionAsk {
    if _, err := client.Beta.Sessions.Events.Send(ctx, session.ID, anthropic.BetaSessionEventSendParams{
        Events: []anthropic.BetaManagedAgentsEventParamsUnion{{
            OfUserToolConfirmation: &anthropic.BetaManagedAgentsUserToolConfirmationEventParams{
                ToolUseID: current.ID,
                Result:    anthropic.BetaManagedAgentsUserToolConfirmationEventParamsResultDeny,
            },
        }},
    }); err != nil {
        panic(err)
    }
}
```